**Two customer results compared: Cox Communications and Cyera**

Anthropic's article of September 15, 2026, "Building an AI-native revenue organization," cites two companies when discussing what sales organizations get from AI. The figures measure different things.

| | Cox Communications | Cyera |
|---|---|---|
| Headline figure | Reported a 7x return in its first year of AI investment | 88% of roughly 1,500 employees used Claude weekly |
| Sales work involved | Validating and enriching sales leads | Drafting outreach |
| Result | Cost cut by 86%; accuracy up from 18% to 97% | BDRs drafted with a skill built from top performers' best work |

The Cox Communications numbers describe financial return, cost and accuracy, and the 7x return is the company's own report. Cyera's number describes how widely Claude was used. Its BDRs (business development representatives) worked from a skill based on what the strongest performers had produced, and Anthropic called this "a quality improvement as much as a time saving."

Anthropic's broader claim in the article is that a single rep who hands call prep to Claude can save time daily, while adoption by the full team makes the benefits compound.

For organizations that want to measure their own results, Anthropic's guide, which shares the article's title, sorts return on investment (ROI) into three groups: efficiency, expansion and new capabilities.